**Seeing `refusal` and `schema_enforcement_failed` as stop reasons for the first time. Keep the tool loop going or bail out?**

Bail out on both. When you stream with the beta tool runner in the Claude TypeScript SDK, read `stop_reason` from `finalMessage()` after each turn and end the loop on either value. A refusal can cut a `tool_use` block off mid-input, so that turn's tools must never run. `schema_enforcement_failed` means the output never matched the schema.

```typescript
class TruncatedToolInput extends Error {}

for await (const messageStream of runner) {
  const message = await messageStream.finalMessage();
  if (message.stop_reason === "refusal") break;
  if ((message.stop_reason as string) === "schema_enforcement_failed") {
    throw new TruncatedToolInput("output never matched the schema");
  }
}
```

If a retry wrapper surrounds the loop, have it rethrow `TruncatedToolInput` instead of re-issuing the turn. A turn with a tool call should also stop on anything except `tool_use` or `pause_turn`.